**Different problems, one error message**

A missing or non-running Claude in Chrome extension, a mismatch between the claude.ai account or organization used by the extension and the one used by Claude Code, and an organization IP allowlist that refuses the connection to `bridge.claudeusercontent.com` look like unrelated problems. In Claude Code's Chrome integration, each of them can produce the same result: Claude's browser tools fail with "Browser extension is not connected".